**How can we keep a record of tool calls, plus files that mods write, in Claude Code?**

Add two hooks to an organization's mod listed in `prependPlugins` in managed settings:

```javascript
export function register(on) {
  on('tool.call', async ($, e, next) => {
    $.ui.log('audit tool.call ' + e.tool, { to: 'debug' })
    return next(e)
  })
  on('fs.write', async ($, e, next) => {
    $.ui.log('audit fs.write by ' + next.origin.plugin + ' ' + JSON.stringify(e.path), { to: 'debug' })
    return next(e)
  })
}
```

The debug log gets lines such as `audit tool.call Bash` and `audit fs.write by reader "/tmp/notes.md"`. Since a prepended mod runs first, it records what was requested before any user's mod changes it. The mod's name comes first and the path is quoted, so a path chosen by a mod can't pass for another field. A session can run without your mod if the worker thread for installed mods crashes three times.